A desktop engineer at an architecture firm has to get Claude working with local project files on several hundred Windows machines and a few dozen Macs. She has found two Windows installer formats and is unsure which belongs in her deployment package.

Work on local files in Claude Cowork requires the Claude Desktop app, so that app is what she deploys. An administrator has two routes: push the installer through the organization's MDM (mobile device management) tool, or allow users to install the app themselves. On Windows, the correct package is the MSIX installer, not the .exe.

She loads the MSIX into her MDM tool for the Windows fleet and pushes the macOS installer to the Macs through the same tool. The push goes out only after identity, access controls, and connectors are confirmed working, because Claude Cowork deployment follows those steps.